**Service account keys and Claude Tag Google Cloud identities**

Service account keys should not be created for a service account that a Claude Tag Google Cloud identity connection acts as. The reason lies in two VPC Service Controls ingress rules: the one for acting as the service account (`iamcredentials.googleapis.com`) and the one for calling a Google API. Both admit the identity from any network, so the perimeter doesn't stop someone with stolen credentials. The connection works with a short-lived identity token, and no service account key is stored in Claude.